**How do I set up a Zoom App so it can use the Layers API for a full-screen experience?**

The in-meeting apps guide in the partner-built Zoom plugin, found in the GitHub repository anthropics/knowledge-work-plugins, starts by importing `zoomSdk` from the `@zoom/appssdk` package. The app then calls `zoomSdk.config()` and declares two capabilities, `runRenderingContext` and `clearRenderingContext`. The Layers API is the part of the Zoom Apps SDK that the guide uses for immersive experiences, and those two capabilities match the calls that later start and stop Layers mode.

```javascript
import zoomSdk from '@zoom/appssdk';

// Layers API for immersive experiences
await zoomSdk.config({
  capabilities: ['runRenderingContext', 'clearRenderingContext']
});
```